**Q: I'm new to the Zoom Video SDK for Web and want a grid of everyone's faces. How can my app tell whether the device can handle that, and how many tiles it can show?**

Two methods on the media stream answer this. `stream.isSupportMultipleVideos()` tells you whether gallery view, meaning several participant videos at once, is possible. `stream.getMaxRenderableVideos()` returns the maximum number of videos that can be rendered.

```javascript
const multipleVideosSupported = stream.isSupportMultipleVideos();

const maxRenderable = stream.getMaxRenderableVideos();
console.log('Can render up to', maxRenderable, 'videos');
```

Get `stream` from `client.getMediaStream()` only after `client.join()`, because it returns undefined earlier. The Video SDK Web reference in the partner-built Zoom plugin for Claude advises degrading gracefully when `isSupportMultipleVideos()` is false, and it names mobile Safari and lower-end devices as such cases.